**How Claude Tag calls connected tools without holding their keys**

Credentials for connected tools stay out of the place where Claude Tag does its Slack channel work. Every thread gets its own isolated sandbox, and no keys are stored in it. Authenticated calls still succeed because, in an Anthropic-hosted environment, the credential is added later, at the network boundary, after the outgoing request is compared with your organization's rules. The model never receives the key either. The component doing the checking and attaching is called Agent Proxy. Claude Tag requires a Team or Enterprise plan.